A static-blog assistant in Python gives Claude Opus 5.6 (`claude-opus-5-6`) a `write_file` tool with `path` and `contents` fields. Its author checks that both fields are present and are strings, then writes wherever `path` points. A teammate asks what would happen with a value like `../../notes.txt`, which passes that check easily.

In Claude API tool use, the `path` argument is model output and must be treated as untrusted. Schema validation confirms the shape of the input and says nothing about where the file lands. The application has to confine the path to a project root before any write:

```python
from pathlib import Path

ROOT = Path.cwd().resolve()

def confine(path: str) -> Path:
    target = (ROOT / path).resolve()
    if not target.is_relative_to(ROOT):
        raise PermissionError("path is outside the project root")
    return target
```

Both checks run before writing: one on the input's shape, one on its destination.